**Every S3 call from one of our roles to the EFS bucket is denied, though its IAM policy allows them. What should I check?**

Check the three bucket policy statements that deny `s3:*` on an Enterprise Frontier Safeguards (EFS) customer-held bucket and its objects:

1. `RequireTls` applies when `aws:SecureTransport` is `"false"`, meaning the request is not over TLS.
2. `OnlyThisStacksAnthropicRoles` applies when the caller is an `anthropic-efs-*` role but not `anthropic-efs-${RoleDigest}-*` in the bucket's own AWS account.
3. `NoAnthropicRoleUnderAPath` applies when the caller's ARN matches `role/*/anthropic-efs-*`.

If the request uses TLS, look at the role's ARN. Any role of yours that needs the bucket, including the one that deploys the CloudFormation template, should have `anthropic-efs-` in neither its name nor its path. Fix the role and leave the bucket policy unedited.